**Finding out which user sent an invite**

To learn whether a person sent an organization invite, and which person, check the sender object in the invite returned by the Claude API. For a User it looks like this, with `user_id` giving that User's ID:

```json
{"type": "user_actor", "user_id": "user_01WxYzAbCdEfGhJkMnPqRsTu"}
```

This object is the value of `created_by` in the Create Invite response from POST `/v1/organizations/invites`. The sender may instead be a service account, an Admin API key, an API key or Anthropic staff, each with its own `type`, and an unrecorded sender leaves `created_by` null.